Finding out whether a setup token left an extra certificate authority (CA) on a Claude Enterprise MCP tunnel takes a comparison, since revoking the token removes none of the CAs it added. For every setup token created, get it revoked, print each install's CA fingerprint, and have an Owner match the fingerprints against the tunnel page's **Certificates** section. A forward proxy's CA is not expected there. Tunnels for which no setup token was created need none of this.